# Code review: a shared default for `event` in Inference hooks activities

This Python function summarizes items from the Compliance API feed (`GET /v1/compliance/activities`). It handles two activity types from Inference hooks, the feature in which an organization's endpoint inspects requests and returns a verdict.

```python
def summarize(activity):
    event = activity.get("event") or "prompt"
    return event, activity["reference_id"]
```

**Comment 1: the default fits only one type.** On `inference_hooks_request_denied`, `event` is `"prompt"`, `"tool_call"` or `"file"`, mirroring the `type` that the endpoint received, and absence does mean `"prompt"`. On `inference_hooks_request_failed_open`, `event` is `"file"` for an upload that went ahead without a verdict, and absence means the request's prompt or its tool calls. Labelling those as prompts is a guess.

**Comment 2: `reference_id` is not a dependable key.** It is the endpoint's own scan identifier on a denial, available only when the endpoint returned one, and it serves to find the record in the inspection provider's console. `request_id` is Anthropic's identifier and appears as an optional field on both types. A denial's value was sent to the endpoint as `request_id`. For a failed-open request, the call carried it if a call was made.

**Comment 3: `reason` is dropped.** A failed-open activity means that no verdict could be obtained and the fail open configuration let the request proceed uninspected. `reason` explains why: `"endpoint_error"`, `"endpoint_timeout"`, `"internal_error"` or `"unspecified"`.

```python
def summarize(activity):
    event = activity.get("event")
    if activity.get("type") == "inference_hooks_request_denied":
        return (event or "prompt", activity.get("request_id"),
                activity.get("reference_id"))
    if activity.get("type") == "inference_hooks_request_failed_open":
        return (event or "prompt or tool calls", activity.get("request_id"),
                activity["reason"])
```